Once a harness only ever appends to its conversations, a rejected thinking block points to a defect, and a defect should be visible at once. On Claude API models with preserved thinking, such as Claude Fable 5.2, each thinking block must come back with the same conversation prefix that produced it. A loud failure on any mismatch is obtained with `prefix_mismatch_behavior` set to `"error"`. A harness that still has a known, unrepaired history edit, for instance a system prompt re-rendered each turn, is not eligible to use that value in production.